Two subsidiaries of a mining company are each adding safeguards to an internal geology-report assistant, and their developers argue over which comes first, the bucket or the workspace.

Both can be right. For Enterprise Frontier Safeguards (EFS), in beta on Claude Platform on AWS, the order turns on whether the organization has a Legacy Zero Data Retention (ZDR) arrangement.

- **With Legacy ZDR:** add the bucket first and confirm it passes **Test setup**. Then create the workspace, selecting the **Enterprise Frontier Safeguards** card during creation.
- **Without it:** create the workspace first and leave that card unselected, since the card needs a bucket that is added afterward. Send no requests until EFS is on.

Either way, the workspace is new and is created at https://platform.claude.com/settings/workspaces.